**How long do scratchpad files last? Does `claude purge` wipe them?**

*Claude wrote a handy helper script to its scratchpad. I figured `claude purge` was the only thing that would delete it, so it's safe as long as I don't run that?*

It's the other way around. `claude purge` doesn't touch Claude Code's temp directory, where the per-session scratchpad lives. What removes scratchpad files is the retention sweep, Claude Code's age-based cleanup: they last as long as the session's transcript, and the sweep deletes the scratchpad when it deletes that transcript.

They can also vanish sooner. The scratchpad sits under the system temp location, so your operating system may clear it, for instance on restart. To hold on to that script, ask Claude to move it into your project.